**I'm new to using Claude in Slack. The prompt offers "Allow" and "Allow with review." Which results do I get to see before the channel does?**

That prompt appears when Claude Tag wants to use your personal connectors, meaning tools on your own claude.ai account such as email or calendar. **Allow with review** holds every result so you see it before it posts. **Allow** is more selective: Claude checks each result for private or sensitive content, holds whatever the check flags, and posts everything else straight to the channel. Either way, approving a held result makes Claude post it in the thread where you made the request. On the Enterprise plan, an admin can require review of every result, and then **Allow** isn't offered.